**Three operational instructions for a workflow run: failures, clock and deadline**

In Claude Managed Agents (beta), an agent with dynamic workflows enabled can start a *run*, in which a workflow written by the agent directs other agents through a many-piece job. The agent builds that workflow from what its system prompt says, so the prompt is where a developer shapes how the run does its work. Reviews of each item can be requested this way, and so can the three behaviors below. Add each line only when the job calls for it, reworded for your domain.

**Failures.** A line can keep the run going when one of its agents fails and make the gap visible in the result:

```text
One agent failing must not fail the run. List a contract whose agent failed as not covered.
```

**The clock.** The agents in a run don't know the date or the time. If the work depends on them, as when judging whether a contract has already expired, add:

```text
Take the current time inside the workflow and give the date and time to every agent.
```

This works even when the agent has no `bash` tool, because today the workflow itself can read the clock. The reading is in UTC, and the API doesn't promise this behavior.

**The deadline.** A run lives for 24 hours by default. The agent can set a shorter lifetime when the prompt asks for one:

```text
Give the run a one-hour time limit.
```

Choose a value a few times longer than the work should take, and keep it under 24 hours. A job expected to finish in about twenty minutes fits the one-hour line above.